**One team fills the batch queue and I'd like to shrink how much their workspace can have waiting. Is that adjustable through the API?**

Not that particular limit. The Rate Limits API list endpoints can show `enqueued_batch_requests` on a `batch` group, but the Set Workspace Rate Limits endpoint can't set it, and sending it returns a 400 error. List responses may include limiter types that aren't settable, and this is one of them.

On a `batch` group, the only limiter type you can set is `requests_per_minute`. A valid request body looks like this:

```json
{ "limits": [{ "type": "requests_per_minute", "value": 50 }] }
```

Post it with the batch group's `rate_limit_id`, using Admin API credentials. Setting workspace rate limits is not available on Claude Platform on AWS.